An organization using customer-managed encryption keys (CMEK) with Claude creates and validates them through the Admin API, where the resource goes by the name "external keys". Since the `ant` CLI has no listed command for it, plan on an SDK or raw HTTP. In Python, call `create` or `validate` on `client.beta.organization.external_keys`. Direct HTTP requests use the path `/v1/organizations/external_keys`.